**Blocks in one API, events in the other**

An invoicing service that wants Claude to call its `create_invoice` function doesn't have to pick a special model, because all Claude models can call developer-defined tools. What it must decide is the API. If the service exchanges content blocks, listing the function under `tools` and trading `tool_use` for `tool_result`, it is using the Messages API. If it declares the function on an agent and trades events with that agent, it is using Managed Agents, where the declaration has `type` `"custom"`. Both arrangements are forms of the same feature, custom tools.